Contractors carry a renovation-estimate app into basements where the signal comes and goes. Its developer wants the running record of the estimating agent's work to be complete after every dropout, with no step shown twice.

Claude Managed Agents supports this through ordering and deduplication. The session's event stream has no replay, so the client opens the stream first, letting it buffer server-side, then reads the full history, then tails live events while checking IDs. In TypeScript:

```ts
const seenEventIds = new Set<string>()
const stream = await client.beta.sessions.events.stream(session.id)

for await (const event of client.beta.sessions.events.list(session.id)) {
  if (!event.processed_at) continue
  seenEventIds.add(event.id)
  handle(event)
}

for await (const event of stream) {
  if (!('id' in event)) continue
  if (!seenEventIds.has(event.id)) {
    seenEventIds.add(event.id)
    handle(event)
  }
  if (event.type === 'session.status_terminated') break
  if (event.type === 'session.status_idle' && event.stop_reason.type !== 'requires_action') break
}
```

Here `handle` is the app's own function. The history loop skips queued events, the live loop skips previews that have no ID, and both exit checks run even for events already seen.